**Getting policy into Anthropic-hosted cloud sessions**

A policy meant to apply to Claude Code sessions in Anthropic-hosted cloud environments has one delivery path out of three. An MDM or OS-level policy does not reach those sessions, and neither does a managed settings file, although both are valid ways of delivering managed settings to Claude Code. According to Anthropic's November 23, 2026 guide to securing coding agents, the path that does reach them begins in the Claude admin console and is called server-managed settings.